Availability of streaming thinking summaries, which shows a summary of Claude's thinking as it arrives and then the answer, covers seven platforms. The feature is stable on every one:

- Claude API
- Claude Platform on AWS
- Amazon Bedrock
- Amazon Bedrock (bedrock-runtime)
- Microsoft Foundry
- Claude Models on Google Cloud (Anthropic managed)
- Claude Models on Google Cloud (Google managed)